**Q: Surely a provider just ignores options it has no use for? I was going to leave `inference.model_fallback` in place when moving our self-hosted Claude Managed Agents server to `gateway`.**

It won't be ignored. `inference.model_fallback` is among the settings that the `gateway` provider doesn't accept, and a server that's switched to `gateway` with such a setting still present doesn't start.

Order matters here. Remove `inference.model_fallback` first, and make the switch to `gateway` afterward. It's only one example, so review your configuration for other settings that `gateway` rejects and take those out before the switch too.

You'd meet this when turning off streaming from another provider, since non-streamed replies require `gateway`.